A company's plugin marketplace doesn't appear on users' machines merely because policy approves it. In Claude Code, automatic registration is limited to the official Anthropic marketplace, depends on the allowlist permitting that marketplace, and can be missed on some machines. Any other approved marketplace is left for the user to add, and the command for that is `/plugin marketplace add`. This is the situation when managed settings contain `strictKnownMarketplaces` alone, with no `extraKnownMarketplaces` entry to pre-register the marketplace.